Before writing field mappings for Splunk, Jonas needs to know what a batch of Claude for Government admin events looks like. His draft parser assumes a bare list of records with exactly three decimal places in every timestamp.

The Claude for Government Compliance API, the read-only audit event feed, returns a JSON envelope:

```json
{
  "data": [],
  "has_more": true,
  "first_id": "<opaque cursor>",
  "last_id": "<opaque cursor>"
}
```

`data`, left empty here, holds the page of events, while `first_id` and `last_id` are the paging cursors. Events carry fields such as `id`, `type` (for example `user.signed_in`), `created_at`, `organization_id`, `organization_uuid` and `actor`. `created_at` has up to six decimal places of seconds, or none, so Jonas loosens his timestamp pattern. He also allows for fields specific to each event type, such as the role a user was changed to or the name of a created key.